**How to launch the deep-mode agent in math-olympiad (step 6d)**

In the math-olympiad skill from anthropics/claude-plugins-official, deep mode is a single agent with no time limit that takes over when the standard tight-budget solvers fail. Step 6d is marked "not optional": after any ABSTAIN at the verify stage, one deep-mode agent is launched automatically before the abstention goes into the output.

1. Place this notice at the top of the prompt:

```
NO WEB ACCESS. Do not use WebFetch, WebSearch, or any tool that touches the internet. Do not look up this problem, its solution, or related problems. You are solving this yourself — the only allowed computation is local (Bash/Python for mod-k arithmetic, small-case enumeration n≤10, symbolic identity checks). If you invoke a web tool, the proof is void.
```

The skill's reason is that finding the solution on AoPS or a blog is cheating and teaches nothing about the skill's actual capability.

2. Supply the problem statement, the best partial proof from the tight-budget solvers and the verifier gap descriptions, which say what specifically did not close.

3. State the computation bounds. Work stays local in Bash/Python, small cases stop at n≤10, and there is a 60-second computation limit. Anything running longer than 60 seconds is probably unbounded, so it gets killed and handled symbolically.

4. Tell the agent how to read small cases: "If n≤10 brute force reveals a pattern the tight-budget solvers missed, that pattern IS the proof structure."

5. Write the abstention only if the deep agent abstains as well.

The skill warns against skipping this step. Problems with √n or log n answers, it says, are often invisible to pure reasoning because the optimal structure is the asymmetric one.